Claude-made widgets for the iPhone and iPad Home Screen, in beta on Pro, Max, and Ultra, come back after a person signs in again, reinstalls the Claude app, or moves to a new device. They return when the Claude app is opened. What was entered in them earlier, such as counts and lists, is gone. It may be necessary to add the widgets to the Home Screen again and to tap "Allow" again.